**Can I see my Claude API calls in the observability tool my team already uses?**

*We have dashboards for every other service. I'd rather not add a separate tool just for Claude.*

You can keep the tool you have. The Claude API and the Anthropic SDK can both produce traces with OpenTelemetry (OTel), a vendor-neutral standard that most observability platforms support, and you view those traces in your existing platform. A trace is the full record of one request as it moves through your system. Three kinds of activity can be traced this way: Messages API requests, tool uses, and Managed Agents sessions. That means the tracing reaches beyond single model calls to the tools and agent sessions around them.